**Score moved, but memory writes stayed flat**

*I edited my Claude agent's prompt to get it writing to memory more often. The eval score went up, which is great, but the memory-write rate is the same as last round. Can I build on this?*

Hold off. That rate is your engagement indicator, the measure of how often the mechanism you targeted actually fired. When the score moves and engagement doesn't, the movement is probably noise or an artifact of the harness, meaning the code that runs and scores the eval. Work out which of the two it is before applying another change. The same reasoning applies when the indicator is tool calls or artifacts produced.